# Decision guide: setting `strict` in a Claude Code marketplace entry

A marketplace entry is the record that lists a plugin in a Claude Code plugin marketplace. It can carry its own fields, `strict` among them, and also any field of the plugin manifest (`plugin.json`) apart from the directory listing fields. `strict` controls whether the entry may add components to a plugin that already has a manifest. Its default is `true`.

**Does the plugin lack a `plugin.json`?** Then `strict` doesn't change the outcome: the entry acts as the manifest with either value. Write any `hooks` field as an inline object. A file path or an array in that field produces an error such as `not yet supported in a marketplace entry` in the **Errors** tab of `/plugin`.

**Does the plugin have a `plugin.json`, and do you want to add components from the entry?** Leave `strict` unset or set it to `true`. Claude Code loads the manifest, then appends the entry's `commands`, `agents`, `skills`, `outputStyles`, and `themes`. Hooks follow a different rule: for an event that the entry declares, its matchers replace the manifest's matchers for that event. An event declared only in the manifest is left as it was.

**Does the plugin have a `plugin.json`, and is `strict` set to `false`?** Keep component fields out of the entry. Declaring any of `commands`, `agents`, `skills`, `hooks`, `outputStyles`, or `themes` counts as a conflict, and loading fails with `Plugin <name> has conflicting manifests`.